**I'm building my first Claude Code plugin that talks to an MCP server, and I'm nervous about handling credentials. What habits should I start with?**

Six practices are recommended by the plugin-dev toolkit's MCP authentication reference. Refer to tokens through environment variables, so the configuration holds only a placeholder:

```json
{
  "headers": {
    "Authorization": "Bearer ${API_TOKEN}"
  }
}
```

Document every required variable in the plugin's README. Always connect over HTTPS, or WSS for WebSocket servers. Implement token rotation. Keep tokens in environment variables rather than in files. Finally, when the service offers OAuth, let OAuth handle authentication; Claude Code runs the OAuth 2.0 flow automatically for SSE and HTTP servers.